**Q: I handle releases for our team. What deployment-related tools come with the CircleCI connector in Claude?**

Seven of the CircleCI connector's tools concern deployments:

```
get_deploy_component
get_deploy_environment
list_deploy_components
list_deploy_component_versions
list_deploy_environments
list_deployments
rollback_deploy_component
```

Going by their names, they cover deploy components and their versions, deploy environments, the deployments themselves, and rollback. They fit what the CircleCI MCP Server, hosted remotely by CircleCI, offers for release work: you can ask Claude to roll back a deployment or check component versions across your fleet without leaving the conversation.